**Honestly, I'm tempted to request every Zoom permission up front so I never have to think about it again. Is there any guidance on how to handle this properly?**

The guidance points the other way. The Zoom plugin, a partner-built Claude plugin in the anthropics/knowledge-work-plugins repository, gives three best practices in its OAuth scopes reference. Scopes are the permissions an app requests during OAuth authorization.

1. Request the minimum scopes, only those the app needs.
2. Explain to users why each scope is needed.
3. Handle denied scopes with a graceful fallback.

As an example of the first practice, an app that only displays meeting details would ask for `meeting:read` rather than `meeting:master`, which grants full meeting access.